**Your existing CloudFormation stack during an EFS bucket change**

The CloudFormation stack for your current Amazon S3 bucket stays as it is when you change buckets in Enterprise Frontier Safeguards (EFS), a beta feature of Claude Platform. Updating that stack to point at a new bucket takes away Anthropic's access to the old bucket at a time when it still holds your data. Give the new bucket a stack of its own. Terraform users follow the equivalent rule and set up the new bucket in a folder of its own.